Two volunteers on an open-source Java game are setting up Claude Code. Ilse runs Arch Linux, while Marco uses a different Linux distribution, and both want to know whether a package manager command will install the Java server they need.

The answer differs between them. The jdtls-lsp plugin for Claude Code uses Eclipse JDT.LS, a Java language server that provides code intelligence and refactoring. On Arch Linux, Ilse installs it from the AUR, the Arch User Repository:

```bash
# Arch Linux (AUR)
yay -S jdtls
```

Other Linux distributions require manual installation, so Marco takes that route. He downloads the server from https://download.eclipse.org/jdtls/snapshots/, extracts it to a directory such as `~/.local/share/jdtls`, and creates a wrapper script named `jdtls` in his PATH. Both volunteers need a JDK at Java 17 or later.